# Decision Guide: Choosing a Client Registration Mechanism for an MCP Client

These choices apply to Model Context Protocol (MCP) clients under protocol version `2026-07-28`.

**You are writing a new implementation and considering Dynamic Client Registration.** Use Client ID Metadata Documents instead. Dynamic Client Registration, where a client obtains its ID without user interaction, was deprecated as of `2026-07-28` in PR #2858. Its remaining purpose is backwards compatibility with authorization servers that lack Client ID Metadata Document support.

**You already depend on Dynamic Client Registration.** The MCP feature lifecycle policy keeps it in the specification for no less than twelve months after the release of revision `2026-07-28`. Only after that period does it become eligible for removal.

**Your client may meet more than one authorization server.** A Client ID Metadata Document suits this. The client ID is an HTTPS URL that you host yourself, and each authorization server resolves it on demand. The ID is therefore portable, and a change of authorization server requires no re-registration.

**The client and server have an existing relationship.** Pre-registration fits, and MCP clients SHOULD offer an option for static client credentials. You could hardcode the client ID (and client credentials, if applicable) for that authorization server, or present a UI where users enter the details of an OAuth client they registered themselves, for instance in a server-hosted configuration interface.

Pre-registered credentials belong to a single authorization server by their nature. When protected resource metadata points to an authorization server other than the one the credentials were registered with, the client SHOULD show an error. It should not silently try the mismatched credentials.